An organization that skipped its tax number when signing up for a Claude Team plan, or needs to change the one on file, can still do so later. The new value takes effect only for upcoming billing cycles and does not reach invoices already completed. Adding or updating the Tax or VAT ID after signup happens in Billing Settings.